The value `opus` came back for both Claude Opus 4.5 and Claude Opus 4.6, and `null` came back for any model outside every model line. A program could sort models into groups on that value and leave the ID strings alone. Since October 1, 2026, `GET /v1/models` and `GET /v1/models/{model_id}` in the Claude Models API carried it in the field named `line`.